"Who won the Lakers game last night?" asks for an up-to-date detail with a simple factual answer. A weather check, a request for recent news headlines, and a request for info about a specific company are similar in kind. In Claude, the feature best suited to all four is web search, rather than extended thinking, which is meant for complex reasoning, or research, which is meant for in-depth reports.